Web data work can mean retrieving something immediately, or it can mean setting up a structured extraction workflow that runs at scale. A plugin for Claude assigns one skill to each of these needs and describes the pair as complementary. Immediate retrieval belongs to the skill called Web Expert, and building extraction workflows belongs to the reusable skill called Agent Builder. Both come in Nimble, the web data toolkit listed in the Claude marketplace.